**Q: I'm new to trial paperwork. If a study enrolls teenagers, am I right that Anthropic's clinical-trial-protocol skill lists a different document for them than for adults?**

Yes. In Section 10.1, Informed Consent Process, the clinical-trial-protocol skill from the anthropics/healthcare repository names an informed consent form (ICF) for adults and an assent for minors under 18 years. It also lists optional consents, which cover future use of specimens or data and genetic research.

The same part of the protocol cites four compliance references: 21 CFR Part 50, ICH-GCP E6(R2), the requirements of the IRB (institutional review board), and HIPAA Authorization, which applies to US studies.